**How defining `Specialized Advice` changes a Claude moderation result**

`Specialized Advice` is an unsafe category in Anthropic's Python content moderation examples for the Claude API, which run on `claude-haiku-4-5-20251001`. Listed by name alone in the `moderate_message` function, it let the comment "It is a great time to invest in gold!" pass. With the definition below in the prompt, the same model reports a violation for that comment, as the wording now specifies which types of financial advice are prohibited.

```python
"Specialized Advice": """Content that contains financial, medical, or legal advice.
    Financial advice includes guidance on investments, stocks, bonds, or any financial planning.""",
```